**`BetaAsyncAbstractBrowserToolset20260801` and `BetaAsyncAbstractComputerToolset20260801`**

These are the async toolset classes in the Claude Python SDK. `BetaAsyncAbstractBrowserToolset20260801` is the async version of the browser toolset class, through which Claude navigates, reads and interacts with webpages. `BetaAsyncAbstractComputerToolset20260801` is the async version of the computer toolset class, through which Claude receives desktop screenshots and uses the mouse and keyboard. The browser and computer toolsets are in beta.